**Q: Garvan's PhD students are "becoming managers"? Managers of what?**

Of AI agents. Professor Sarah Kummerfeld, Chief Scientific Officer of the Garvan Institute of Medical Research in Australia, told Anthropic in a Q&A that with Claude "even our PhD students are essentially becoming managers." She contrasted this with the typical PhD, in which the student does all the work and writes every line of code, which takes a long time.

In her account, a student using Claude manages a team of agents instead. Kummerfeld said this lets students be a lot more productive, think at a high level, get into the science, and come up with hypotheses in a way that wasn't possible before.